Luis, an administrative officer at a municipal court, reaches the part of Claude setup about seats and funding and finds no fields to fill in. He can't type a seat count or add money, and he wonders whether the page failed to load.

The **Seats & credits** step of the Claude for Government organization setup wizard is a status display rather than a form. Seats are allocated outside the wizard, and Anthropic adds credits to the billing account that the organization draws from, so the organization owner has nothing to enter here. Each line on the step is a check from the Readiness page and names who it is waiting on. Luis reads the lines to learn who holds each open item. He can leave with **Continue later** and return through the admin portal's setup banner when he is ready.